A warehouse label printer takes Claude's JSON and maps values to label slots by position: first the SKU, then the bin, then the quantity. After upgrading to Claude Sonnet 5.6, some labels print with values in the wrong slots, and a few fail to parse.

Readers of structured outputs or strict tool use responses on Claude Sonnet 5.6 need a few updates, beginning with the latest version of the SDK. The stop reason comes first: JSON output is usable only at `end_turn`, and tool calls should run only at `tool_use`. The JSON must be taken from the final `text` block, since an earlier one can contain unfinished JSON. Values must be looked up by key, so the printer reads `sku`, `bin` and `quantity` by name, because fields might not arrive in the schema's order.